**`bedrock.$AWS_REGION.amazonaws.com`**

`https://bedrock.$AWS_REGION.amazonaws.com` is the host that receives Archive Session requests for Managed Agents on Amazon Bedrock, a beta part of the Claude API. The host is regional: `$AWS_REGION` is a shell variable that stands for the AWS region. Joining the host to the endpoint's path gives the complete address, where `$SESSION_ID` holds the identifier of the session to archive:

```
https://bedrock.$AWS_REGION.amazonaws.com/anthropic/v1/sessions/$SESSION_ID/archive
```